**Restoring a missing key tool on Windows**

A technician at a manufacturing plant suspects that a freshly imaged Windows PC lacks the program that Claude Desktop needs to check server keys. The app's built-in SSH client fails the host key check when it can't run `ssh-keygen`.

For SSH remote sessions on Windows, she follows these steps:

1. If `sshClientPath` is set, look for `ssh-keygen.exe` beside the program that it names.
2. As the user who runs Claude Desktop, open a new Command Prompt or PowerShell window and run:

   ```text
   where.exe ssh-keygen
   ```

3. If neither step finds the program, install Win32-OpenSSH 9.4 or later, and repeat step 2 to confirm that it is on the user's `PATH`.
4. Quit and reopen Claude Desktop.

Step 2 is run as the app's user, not from the technician's own account.